# Questions and Answers: Coding With Claude at Financial Firms

*Which financial firms cite coding as a reason for choosing Claude?*

Citi and Carlyle both do, in statements on Anthropic's Claude for financial services page. Citi said it picked Claude for its AI-powered Developer Platform because of advanced planning and agentic coding capabilities, and it also named a focus on safety and reliability and compatibility with its workloads. Carlyle listed strong coding capabilities first among its reasons for making Claude a key part of its AI technology stack, followed by agentic reasoning and continual advances in the underlying models and key features.

*Is Carlyle's use limited to engineering?*

No. Carlyle called Claude a core tool across the firm, from investing to operations to portfolio management.

*Has any firm described adopting Claude Code across its engineers?*

FactSet has. It said firm-wide Claude Code adoption across its engineering organization was speeding up how quickly it could ship capabilities for clients.

*Which capabilities did FactSet mean?*

FactSet's clients are institutional investors, asset managers, hedge funds and banks, and FactSet said they increasingly want AI-assisted workflows that run directly against select sets of its data. Its partnership with Anthropic brings Claude into a hosted programmatic environment where those clients can reason over FactSet market data, research and analytics.

*What has a customer said about a specific model in Claude Code?*

One customer addressed Claude Fable 5: "Claude Fable 5 delivers more capable engineering in fewer turns than prior models—handling the complex multi-agent workflows our employees run daily in Claude Code." The Citi, Carlyle and FactSet statements do not name a model version.